The server API key of a self-hosted Claude Managed Agents deployment reaches every file in the Files API, which is in preview there. Administrators have the same scope. Access to files depends on role, and these two are not restricted to particular uploaders or sessions. A backend script that authenticates with the server API key can therefore reach files that other people uploaded, along with the files of any session.